Gabriel maintains the proxy for a robotics team. A developer reports that Claude Code gave up on a turn during a long thinking pause. In Gabriel's logs are one or two requests, each open for about 20 minutes, and then `502` or `504` errors.

That signature belongs to a Claude apps gateway whose upstream, the provider serving the model, is set to `provider: anthropic`. The stream delivered its first response event and afterward carried only keepalive pings, so Claude Code ended it. Claude Code then re-sent the request without streaming. Each reply took longer than the gateway's `timeouts.upstream_ttfb_ms` wait or the proxy's own timeout, which produced the errors.

The fix targets the first step of that chain: raise `CLAUDE_STREAM_IDLE_TIMEOUT_MS` for the team's developers.